What should a small helper program look like when Claude is the one calling it? A developer at a sailing school asks this while automating course booking PDFs, whose field list she has been copying out by hand.

Anthropic's example Agent Skill, a bundle of instructions and executable scripts for Claude, includes `pdf/extract_fields.py`, a Python script shown here with part of it omitted:

```python
from pypdf import PdfReader

def write_field_info(pdf_path: str, output_path: str):
    """Extract form fields from PDF and store as JSON."""
    reader = PdfReader(pdf_path)
    fields = get_fields(reader)
    with open(output_path, "w") as f:
        json.dump(fields, f)

# ... omitted ...

if __name__ == "__main__":
    if len(sys.argv) != 3:
        print(f"Usage: python {sys.argv[0]} <pdf_path> <output_json_path>")
        sys.exit(1)
    write_field_info(sys.argv[1], sys.argv[2])
```

`write_field_info` opens the PDF with pypdf's `PdfReader`, collects the form fields and writes them with `json.dump`. A call with the wrong number of arguments prints the usage line and ends with `sys.exit(1)`.